**Q: I'm new to Claude Academy and I like having something to show when I finish a class. If I work through the advanced Model Context Protocol course, is there a test at the end, or any kind of recognition?**

There are both. "Model Context Protocol: Advanced Topics" on Claude Academy closes with a section called "Assessment and next steps". It includes a quiz titled "Assessment on MCP concepts", where MCP is short for Model Context Protocol, along with a completion badge. In the course outline, this final section follows the two teaching sections, "Core MCP features" and "Transports and communication", so the quiz is listed just after the lesson "State and the StreamableHTTP transport".